An outage notice can do more than report the facts of the incident. It can suggest a workaround where one is available, say "I'm personally tracking this" and promise an update, link the status page for real-time information, and apologize while describing prevention steps when those are known. These elements follow the labeled fields for what happened, impact, status and resolution time in the incident template of the `/draft-response` skill, which is part of the customer-support plugin in Anthropic's knowledge-work-plugins GitHub repository.